A small team runs a recipe app that turns photographed cookbook pages into shopping lists through the Claude API. The bill has grown, and they have already added prompt caching, trimmed their inputs and moved nightly jobs to batch processing. Now they want to lower the model's thinking, add spending limits and try a cheaper model, all in one release.

Those remaining changes are of a different kind. Effort (how deeply the model thinks and uses tools) and budgets are the first tradeoff levers in Claude API cost optimization: they, and every lever after them, such as model choice, give up capability to save money. The team should measure them against an eval, a set of sample requests with a check on each outcome, and change one thing at a time. Each change is kept or reverted on its result before the next one is tried.